Charts and dashboards for store staff are examples of in-portal UI, one of four skill areas that Anthropic packaged for the operations side of commerce. The remaining three are sales analytics, catalog and inventory management, and marketing and promotions. Together these skills deliver the capabilities of the merchant agent, and they ship in the repository of Anthropic's commerce blueprint.